**If I turn off email invitations for artifacts in our Claude organization, do the existing invitations get wiped?**

Accepted invitations aren't deleted, but they go dormant. When an owner on a Team or Enterprise plan turns off email invitations (a beta feature), invited people can't open the artifact until the setting is turned back on. Pending invitations keep their clock running and still expire 30 days after they were sent.

One group can be exempt on Enterprise plans. Colleagues invited at a domain your company has verified keep access while two things hold: they're signed in to another organization under your parent organization, and "Email invitations within your parent organization" is on.